**There seem to be two AWS guides for customer-managed keys. How do I tell which one my organization should follow?**

Look at the sidebar of the Claude Console. If it shows **Account managed by AWS**, follow the procedure for customer-managed encryption keys (CMEK) on Claude Platform on AWS. In that procedure you create an AWS KMS key in your own AWS account and then attach the key to a workspace.

When the sidebar doesn't show **Account managed by AWS**, that procedure isn't the one for you. Use the separate guide called "Set up CMEK with AWS KMS" instead. Both guides involve AWS KMS, so the fact that you plan to use a KMS key doesn't settle the question. The sidebar label does.